**Briefing: how Community Funding NZ's data is maintained**

*Subject.* Community Funding NZ is a Claude marketplace plugin built on a database of New Zealand community grant funders. Its entries cover councils, foundations, government programmes, community trusts and gaming trusts.

*Who is responsible.* The company behind the plugin is All Too Human. By its own description it is a small technology company based in Motueka, Te Tauihu, and it builds tools for local businesses, community groups and iwi.

*How the data is updated.* According to All Too Human's listing, the company runs its own crawler to keep the data fresh, and the company also reviews the data.

*How users contribute.* The plugin's feedback tools accept three kinds of submission. An applicant can report how an application went. Someone who knows of a funder that is absent from the database can suggest it. A user who notices a wrong detail can flag it. None of these submissions changes anything until a person has reviewed it.

*The limit to keep in mind.* All Too Human warns that funders' deadlines and criteria can change. Its advice is to "always confirm on the funder's own website before applying." An applicant who finds a closing date or an eligibility rule through Community Funding NZ should therefore check it with the council, trust, foundation or programme's own site before sending the application.